Priya maintains internal tooling at a logistics company. Every quarter she opens the Anthropic Console and edits the settings of a dozen team Workspaces by hand, and she wants a script to do it instead.

The Claude API has a call for this in its beta organization API: Update Workspace. It is a POST request, and the Workspace being changed is named in the URL through the path parameter `workspace_id`, which is a string:

```
POST /v1/organizations/workspaces/{workspace_id}
```

Her script substitutes each Workspace's ID into that path and puts the changes in the request body. Two headers are accepted, and both are optional: `anthropic-version`, a string, and `anthropic-beta`, an array of beta values. The beta header matters when she touches `inference_data_privacy`, because that body field requires the value `efs-2026-10-01`.